A developer building an internal chat bot wants it to post whenever someone changes which GitHub repositories Claude Code can reach. Her first version compares screenshots of settings by hand each Friday.

The Compliance API feed (`GET /v1/compliance/activities`) gives her the event directly. A `ccr_agent_proxy_profile_updated` activity records that the configuration of a Claude Code agent proxy profile, a reusable bundle of access policy, was updated. It identifies the profile by `profile_id`, for example "capp_01HX...". Its optional `github_access_changes` array holds one entry per GitHub App installation whose access changed, each named by `github_installation_id`. The array is empty when the update did not change GitHub access, so her Python bot skips those updates:

```python
for change in activity.get("github_access_changes") or []:
    print(activity["profile_id"], change["github_installation_id"])
```